Anthropic's 2026 State of AI Agents Report recorded what organizations intended to do with AI agents in 2026, as stated in a late-2025 survey run with the research firm Material. It found that 81% planned to tackle more complex use cases. The report broke out two kinds of plan: 39% would be developing agents for multi-step processes, and 29% would be deploying agents for cross-functional projects.